Can an Enterprise Frontier Safeguards (beta) storage setup on Amazon S3 be done entirely by script? Most steps can go through the Admin API, but the setup file and commands, prefilled with your values, still come from the Claude Console. Building the resources by other means is allowed only when they match the file, so you need it either way. After the bucket is registered, an Organization Admin selects **Organization** on the Data retention page at platform.claude.com/data-controls/retention, clicks **Finish setup** next to that bucket, and stops at **Create in AWS**.